anthropics/claude-code-playground, maintained by Anthropic's DevRel team on GitHub, collects four kinds of content. The first shows how the team actually sets up Claude Code: real hooks, `CLAUDE.md` files, `settings.json` examples and end-to-end personal workflows, with commentary on why. The second is demos of what is possible. The third is reusable skills that the team uses itself and that are not part of the official plugin marketplace. The fourth is launch demos.